**Setting a participant's display name in Unity**

The name displayed for a participant in a Zoom Video SDK Unity app is taken from the game or app profile identity, according to the partner-built Zoom Plugin for Claude in the GitHub repository anthropics/knowledge-work-plugins. Its Unity environment variable table labels the value "Runtime" rather than required. The variable that holds this display name is `VIDEO_SDK_USER_NAME`.